**I keep seeing both `JoinBo` and `JoinBO` in Zoom Windows Meeting SDK breakout room code. My guess is they're separate methods on separate interfaces. Is that so?**

Yes. They belong to two roles and differ in casing and, for joining, in arguments. `IBOAttendee`, the Attendee role for regular participants, has `JoinBo()` and `LeaveBo()` with a lowercase "o", and they work on the participant's assigned room with no arguments. `IBOAssistant`, the Assistant role for joining any room, has `JoinBO(roomId)` and `LeaveBO()` with a capital "O", and its join method takes a room ID.

```cpp
// IBOAttendee* attendee
attendee->JoinBo();
attendee->LeaveBo();

// IBOAssistant* assistant
assistant->JoinBO(roomId);
assistant->LeaveBO();
```